**Troubleshooting unexpected output from a large language model**

These entries apply ideas from Claude Academy's course "AI capabilities and limitations", which describes large language models in general.

**Symptom: the answer cites a reference that doesn't exist.**
The property involved is Next Token Prediction. Answers are generated token by token, each step a prediction of what should come next, so the result can sound true without being true. The mechanism is excellent at familiar jobs like summarizing or reformatting. Fabrication signals a task where prediction alone isn't enough.

**Symptom: the model is wrong about something recent or obscure.**
Two things shape what a model knows: its knowledge cutoff and uneven coverage in its training data. Consider whether web search, retrieval or tool use is the fix. The course teaches you to recognize those cases.

**Symptom: earlier material seems forgotten, or part of a long document was overlooked.**
Look at the context window, which is the model's working memory. It holds everything the model can attend to right now and nothing more, and its edge is hard. Content can fall off without notice, and attention is not spread evenly over a long document. If you opened a fresh session, it does not remember the previous one.

**Symptom: an instruction was ignored or followed in the wrong way.**
This is a matter of Steerability, the control your instructions give you. Steering slips with long reasoning chains, abstract requests and demands for native precision, and the course names reasoning drift and letter-over-spirit as failures of this kind. Rewrite the request so that it is short, concrete and verifiable, like "respond as a table" or "under 100 words".